The request body of `POST /v1/organizations/plugins` (Plugins API, Claude Enterprise only) is `multipart/form-data` with three fields. `files[]` carries the plugin, either as a single `.zip` or `.plugin` archive or as one part per file. `marketplace_id` is optional and names an organization-owned `manual` marketplace. Left out, it defaults to the library marketplace, which is created on first use. `release_notes` is also optional, holds up to 5,000 characters, appears in claude.ai's version history, and is returned on the version.